**Q: I just installed the Code Modernization plugin for Claude Code and heard it has telemetry. I assume that means it uploads bits of my legacy code and my prompts?**

No. The Code Modernization plugin (`code-modernization` in the `claude-plugins-official` marketplace) does count how it is used, so that the next version can be better, but it sends whole numbers only. Code, file names, system names, paths, prompts and anything you typed are never sent. What goes out are integers, such as a code for which command was typed, how many business rules were found, or which operating system the plugin ran on. Even the folder path is reduced to number flags, for example whether it contains a space, and the path itself is not included.